Claude Tag is the Claude app that works in Slack channels. Anthropic's Business Associate Agreement (BAA) does not cover it. A healthcare organization can still use Claude Tag, but only for work that doesn't involve protected health information (PHI). The organization has to configure it so that PHI never enters any place Claude can read, which means channels, direct messages and connected tools.